Typos in past customer messages get silently corrected by a pet-boarding chat assistant before each new request. On Claude Sonnet 4.6 no call has ever been refused, so the developer left this off the migration list for Claude Sonnet 5.6.

A clean record on the current model proves little. Claude Sonnet 5.6 requests go through a prefix check: when a thinking block is sent back, the system prompt, tools and earlier messages before it must be unchanged, or the Messages API returns a 400 error by default. Claude Sonnet 5, Sonnet 4.6, Sonnet 4.5, Sonnet 4 and Haiku 4.5 don't run that check, and Claude Sonnet 5.5 and Haiku 5.5 might accept the same request.

The conversation handling should therefore become append-only before the switch, with new turns added at the end and past messages left as they were sent.